**I'm writing test fixtures for our Claude Compliance API client. What does a missing-scope response look like, and is it identical everywhere?**

It's an HTTP 403 with error type `permission_error`. The message lists the scopes the key carries after `Got:`, followed by the scopes the endpoint accepts:

```json
{
  "error": {
    "type": "permission_error",
    "message": "Missing required scopes. Got: ['read:compliance_activities'] Needed one of: ['read:compliance_user_data', 'read:org_audit']"
  }
}
```

Here the key holds only `read:compliance_activities`, while the endpoint accepts either `read:compliance_user_data` or `read:org_audit`. Add a second fixture for the delete endpoints, because their wording differs: the message says `Needed: [...]` in place of `Needed one of: [...]`. If your client extracts scopes from the message text, test it against both forms.